After a teammate's script pulled a designer's personal Claude plugin, an engineering manager goes looking for a trace of who fetched what. In a Claude Enterprise organization, the place to check is the Compliance API activity feed. When the Download Plugin Version Archive endpoint of Anthropic's Plugins API serves a plugin from a member's personal marketplace, the feed can log a `claude_plugin_archive_accessed` event naming the key, the plugin, the version and the member.

The manager should not read a missing event as proof that nothing was downloaded. Recording happens only while activity events are captured for the plugin's organization, and a record is not guaranteed even under that condition. The endpoint serves the files regardless of whether the download gets recorded.